**A pairing conversation about changing a Managed Agents prompt in Ruby**

Priya and Tomas maintain a Ruby service built on Claude Managed Agents, where an *agent* is the stored, versioned definition that sessions refer to.

**Tomas:** The agent should always write tests. If I change the prompt, do we lose the old one?

**Priya:** No. A version can't be modified once it exists. An update that changes the agent adds a new version, and you read its number from the returned object.

```ruby
updated_agent = client.beta.agents.update(
  agent.id,
  version: agent.version,
  system_: "You are a helpful coding agent. Always write tests."
)
```

**Tomas:** How do I start a session that names the new one?

**Priya:** Use the typed hash for `agent:`, which holds an ID and a version. Add a `title:` string too, and `async_tools` as we usually pass it.

```ruby
session = client.beta.sessions.create(
  agent: {type: "agent", id: updated_agent.id, version: updated_agent.version},
  environment_id: environment.id,
  async_tools: {type: "enabled"},
  title: "Tests-required trial"
)
```

**Tomas:** I've lost track of how many times we edited this agent. Can I see the history?

**Priya:** `client.beta.agents.versions.list` takes the agent ID. The results are paged, and `auto_paging_each` walks through all the pages for you.

```ruby
client.beta.agents.versions.list(agent.id).auto_paging_each do |version|
  puts "Version #{version.version}: #{version.updated_at.iso8601}"
end
```

**Tomas:** So each line gives a number and an update time. And when we retire the agent next quarter?

**Priya:** Then we archive it. The returned object has an `archived_at` field, which we can print in ISO 8601 form for the changelog.

```ruby
archived = client.beta.agents.archive(agent.id)
puts "Archived at: #{archived.archived_at.iso8601}"
```

**Tomas:** All of it is under `client.beta`, and the prompt keyword keeps its trailing underscore on updates as well.